Pitch books and buyer lists call for short company summaries, and Claude can produce them at 1-2 pages each. The deliverables include an investment thesis summary covering growth drivers and risks, an overview document with positioning and key metrics, and a profile presentation with an executive summary. PitchBook is recommended for private company fundamentals and developments, while FactSet, CapIQ, or Daloopa supply public fundamentals. Claude for Financial Services users who gain access to the research preview through the waitlist get this from the strip profile/business overview creation Skill.